**The wrapper's permission mode is ignored in some sessions**

Olu added a permission flag to his wrapper script, and most sessions follow it. One developer's session doesn't, so Olu restarts it on the runner, and it still ignores the flag.

```bash
#!/bin/bash
exec "$CLAUDE_RUNNER_CLAUDE_BIN" "$@" --permission-mode auto
```

The script is correct. In Claude Code self-hosted environments (public beta on Team and Enterprise plans), the wrapper is the executable that the runner starts in place of the Claude Code binary, and a mode appended there applies only until a client sets one. After that it no longer applies, even once the session restarts on the runner. For example, claude.ai/code sets a mode with the session's first message when its mode dropdown shows Auto, or when someone picked a mode there.

Olu should ask what the developer chose in that dropdown. He should also pin auto mode only on hardened environments with default-deny network egress.